A user who steps away and reads only the final message still needs to learn what the agent found, what it did and what comes next. Claude Fable 5.2 can be asked in the system prompt for such a standalone recap, along with one line of intent at the start and brief updates while it works. Across Anthropic's coding tasks, every run with this text had a message ahead of the first tool call, at a cost of about 20 percent more output tokens per task. This signal-intent text suits setups with a human directly in the loop.